**Giving Claude more than one tool in a Python agentic loop**

A loop that starts with a single tool, such as the image zoom function in the Claude Cookbook, can grow with two small steps. Write the new Python function and decorate it with `@beta_tool`, which derives its schema from the signature and docstring. Then extend the argument `tools=[zoom]` so that it also contains the new function. When Claude calls a tool, the call is routed to the function with the matching name. That name-based dispatch is handled by `client.beta.messages.tool_runner` in the beta namespace of the Anthropic Python SDK.